`InputResponses` is the Model Context Protocol (MCP) 2026-07-28 map in which a client answers server-initiated requests under their original keys. In this example, `github_login` answers an elicitation request with the action `"accept"` and the name `octocat`, while `capital_of_france` answers a sampling request with an assistant message, a `model` and a `stopReason`:

```json
{
  "github_login": {
    "action": "accept",
    "content": {"name": "octocat"}
  },
  "capital_of_france": {
    "role": "assistant",
    "content": {"type": "text", "text": "The capital of France is Paris."},
    "model": "claude-3-sonnet-20240307",
    "stopReason": "endTurn"
  }
}
```